A QA tester's sandbox already has an X display running, and he would rather share that screen than start a second one. With the Computer Toolset Quickstart from Anthropic's anthropics/claude-quickstarts repository, he can put `x11vnc`, a VNC server, in front of the existing display:

```bash
x11vnc -display :0 -nopw -localhost -forever
```

This works, with one side effect the README points out. `x11vnc` polls the screen, so a screenshot taken right after a click or keystroke can show the screen as it was before that input. The model running the task, `claude-sonnet-5-5` unless `MODEL` names another, then repeats the action or takes another screenshot. If he notices repeated actions or extra screenshots in the output, stale frames from polling are one explanation. The server has no password, so `-localhost` stays in the command.